Every skill in the privacy-legal plugin relies on an escalation matrix, and the shape of that matrix depends on the user's practice setting. The same answer also changes some of the questions on authority over data processing agreements (DPAs). Users choose among in-house, midsize/large firm, solo/small firm with no hierarchy, government/legal aid/clinic, or a practice outside all of these, and the choice is saved as `**Practice setting:**` under `## Who we are` in the practice profile that the plugin reads. The question is asked by the `cold-start-interview` skill in Anthropic's claude-for-legal GitHub repository.